**Questions and answers: Claude Fable 5 working overnight at Cognition**

*Who said Claude Fable 5 could be left running overnight?*
Silas Alberti, SVP of Research at Cognition, the company behind the AI software engineer Devin. His team trains and tests Devin's models, and he has tested nearly every Claude model in it. A claude.com article dated July 10, 2026 reported that Claude Fable 5 was the first he would trust with an overnight run.

*What happened on those runs?*
Alberti described telling the model before bed, "Okay, just please keep working on this and don't stop until I wake up." In the morning it had been working for eight hours straight and making real progress, which was new to him. He named this horizon, how long the model can be self-sufficient, as the biggest change, and he counted it among the true step changes that come about once a year.

*Why did the horizon hold?*
The article credited Claude Fable 5's ability to stay clear-headed in messy context. It was the first model to use Cognition's internal debugging tools properly, paging through logs in the browser and reaching conclusions despite the noise.

*Did Cognition believe its benchmark result right away?*
No. On seeing the score on Frontier Code, its in-house benchmark, the team suspected a bug. Such jumps usually bring weeks of debate about real-world quality, but this time the engineers' own use agreed with the numbers. Alberti called that "kind of a shocker."

*Why does duration matter to Cognition?*
Its founding bet was that agents should run in the cloud for hours. Models fell short of that in the company's first year, and Alberti said Claude Fable 5 makes the full bet viable.